**`disableSideloadFlags` and `addPlugins`**

`disableSideloadFlags` is a managed setting that an administrator can turn on. While it is on, a TypeScript Agent SDK call to `reloadPlugins()` that uses `addPlugins` to load new plugin folders rejects with `reload_plugins add_plugins is disabled by managed settings (disableSideloadFlags)`. The folders are not added, and the session keeps the plugins it already had. Loading the folder requires asking that administrator to remove the setting. `addPlugins` is supported from Agent SDK v0.3.301 and Claude Code v2.1.301.